More speed on Claude Platform can be paid for with money or with intelligence. A developer who accepts premium pricing, and whose model is among those that support it, can get output at up to 2.5x higher speed through fast mode. A developer who would sooner give up some intelligence in return for speed and lower cost uses the effort parameter, provided the Claude model is one of the several that have it.